**Tag key in the report row doesn't match what I sent**

*My Usage and Cost Analytics API request grouped by project tag `Cost_Code` succeeded, but my code can't find `Cost_Code` in the rows. Bug?*

Probably not. In the project tag beta (header `analytics-usage-cost-2026-08-24`), keys in a report request aren't case-sensitive, so `Cost_Code` can match a key stored as `cost_code`. Rows show the key as it's stored, which can differ from your spelling. Your code has to read the row's value with the stored key.

To see the stored spellings, list your tag keys with an Enterprise Admin API key that has the `read:project_tags` scope.

Values behave differently: they are case-sensitive in a report request, so `cc-4410` and `CC-4410` aren't the same filter value.